Take rate appears as a key metric for two industries: payments, where it sits beside GPV (gross payment volume), attach rate and transaction margin, and marketplaces, where it joins GMV (gross merchandise value), buyer/seller ratio and repeat rate. SaaS competitors get a different set of five: ARR (annual recurring revenue), NRR (net revenue retention), CAC payback, LTV/CAC and Rule of 40. These lists come from the industry metrics table of the competitive-analysis skill, which Anthropic publishes in its anthropics/financial-services repository for building competitive landscape decks.